**Timeline: the story told at Code w/ Claude London 2026, and what followed**

**Boris Cherny's secondary school years.** Cherny, who spoke in London as Head of Claude Code, traced his first sense of the "magic" of coding to this period. His TI-83 programs solved math homework and tests for him, and he taught himself HTML to improve sales from his Pokémon card listings on eBay.

**The layers accumulate.** Programming got complicated somewhere along the way, Cherny suggested in his keynote. Build systems, typecheckers and compilers each put more distance between "I have an idea" and "it runs".

**The London conference.** Cherny opened the keynote with those memories. Anthropic also announced two Claude Platform capabilities for Claude Managed Agents. Self-hosted sandboxes arrived in public beta and let agents work in a sandbox under the customer's control. MCP tunnels arrived in research preview and connect agents to private Model Context Protocol (MCP) servers.

**May 26, 2026.** Anthropic's recap appeared. It said agents are collapsing the distance between idea and working code again: "you describe a problem, and the program shows up." The recap called this the calculator feeling, "except the calculator can write a distributed system." It also noted that recordings of the London keynote and breakout sessions were available.

**June 5–6.** The recap gave these dates for the next Code w/ Claude stop, in Tokyo, and said every Day 1 keynote and breakout session would be streamed live.